**List Telemetry Destinations on Google Cloud (Anthropic managed)**

List Telemetry Destinations, a beta organization endpoint of the Claude API, has its own URL on Google Cloud (Anthropic managed). The host is `claude.googleapis.com`, and the usual path `/v1/organizations/telemetry_destinations` follows the prefix `/v1/projects/$ANTHROPIC_GOOGLE_CLOUD_PROJECT/locations/global/claudeOrganization/invoke`. The bearer token in the `Authorization` header comes from `gcloud auth application-default print-access-token`, and the request sets `anthropic-version` to `2026-10-21`.

```bash
curl https://claude.googleapis.com/v1/projects/$ANTHROPIC_GOOGLE_CLOUD_PROJECT/locations/global/claudeOrganization/invoke/v1/organizations/telemetry_destinations \
    -H 'anthropic-version: 2026-10-21' \
    -H "Authorization: Bearer $(gcloud auth application-default print-access-token)"
```